**I only feed `event_delta` events into the Go accumulator for Managed Agents live previews, since the others seem irrelevant. Is that how it's meant to be used?**

Feed it everything. `anthropic.BetaManagedAgentsEventAccumulator`, the Anthropic Go SDK's helper that assembles the partial pieces (deltas) of an agent message, expects `Accumulate` to be called on every event in the Claude Managed Agents stream. The event type matters when you read: on an `event_delta`, `acc.AgentMessageText(event.EventID)` returns the message text so far, meaning the assembled text and not only the newest piece.

```go
var acc anthropic.BetaManagedAgentsEventAccumulator
for stream.Next() {
    event := stream.Current()
    acc.Accumulate(event) // every event
    // on an event_delta: acc.AgentMessageText(event.EventID)
}
```

The stream must have been opened with `EventDeltas: []anthropic.BetaManagedAgentsDeltaType{"agent.message"}`.